Seeing an ad change before it touches a live account is possible in Toffu, the marketing plugin for Claude, because proposing and applying are separate steps. During the proposing step the change is saved, a preview comes back, and the ad account receives nothing. The tools responsible form the `propose_*` family, which includes `propose_create_campaign`, `propose_update_ad_set`, `propose_write` and `propose_change`, among others.